A chess coaching app has two buttons. "Quick hint" should need little deliberation, while "Full game review" should get as much reasoning as possible. The developer wants one model behind both and a dial for how hard it works.

On Claude Opus 5.6, that dial is the effort level, set with `output_config.effort` in a Messages API request. It controls how much the model thinks. There are five values: `low`, `medium`, `high`, `xhigh`, and `max`. The default is `medium`. Thinking is always on for Claude Opus 5.6, so lowering effort is how to get less of it.

The app can pick a level per request in Python:

```python
client = anthropic.Anthropic()

def coach(prompt, effort):
    return client.messages.create(
        model="claude-opus-5-6",
        max_tokens=16000,
        output_config={"effort": effort},
        messages=[{"role": "user", "content": prompt}],
    )

hint = coach("Suggest a move: ...", "low")
review = coach("Review this game: ...", "max")
```